Ingrid runs her company's OpenID identity provider. Web apps sign in through it without trouble, yet a Model Context Protocol (MCP) client stops right after reading the provider's metadata and never shows a login screen.

A likely cause is a missing `code_challenge_methods_supported` field. MCP clients use it to confirm support for PKCE, the verifier-challenge mechanism that protects authorization codes. OpenID Provider Metadata does not define this field, although OpenID providers commonly include it.

The MCP authorization specification, version 2026-07-28, makes it mandatory on both sides. A client using OpenID Connect Discovery 1.0 MUST verify that the field is present in the provider metadata response and MUST refuse to proceed if it is absent. An authorization server providing OpenID Connect Discovery 1.0 MUST include it to be compatible with MCP. If the field is missing, the client behaved correctly, and Ingrid's fix is to publish it.